Changing a Word document that already exists cannot be done with docx-js (the `docx` npm package), because that library does not open existing files. The way around this relies on the format itself: a .docx is a ZIP of XML files, so it can be unpacked, edited in `word/document.xml`, and packed up again with `zip`. Building a fresh document is where a docx-js script fits, and simply reading one calls for `pandoc -t markdown file.docx`. This three-way split by task is how the docx skill in Anthropic's anthropics/skills repository directs Claude's work on Word files.